A working folder is a folder on your machine that Claude reads from and writes to during a task. To set one up for a forecast, drag the files Claude will use into a single folder, for example the driver model, last quarter's assumptions memo and the headcount plan. Then give Claude access to that folder in the Claude desktop app. Claude takes its inputs from there and saves the extended model, the scenario tabs and the memo back to the same place.